A machine learning engineer at a small startup has been training a custom version of a model on his company's examples. Newer general models keep arriving, and he is unsure whether the custom training is still worth the effort.

The team behind Juno, an AI health assistant for people with chronic illness, went through this decision. Early on they relied on a fine-tuned model, meaning one given extra training for their task. They found that prompting Claude, and moving to each newer release, beat what fine-tuning gave them. So they shifted to a system prompt, the standing instructions given to the model. The work did not disappear: they refined that prompt to roughly 4,000 lines over three to four months so that it would perform consistently well for Juno's users. This was Juno's finding for its own product.